**Q: I run very long Claude Code sessions on a 1M-context model. When does auto-compact kick in, and was the timeout on huge contexts ever fixed?**

Claude Code 2.1.260 (September 3, 2026) improved auto-compact, the automatic compaction of a conversation, for 1M-context models in two ways.

The first concerned timing: Opus and Fable sessions on 1M-context models were changed to compact shortly before the 1M-token limit. The second concerned the timeout you are asking about: recovery compaction on very large contexts no longer times out at 10 minutes.

Both improvements arrived in the same release, so if you saw recovery compaction stop at the 10-minute mark on an earlier version, update to 2.1.260 or later. `claude --version` prints what you have installed.